Nine files, read in order, make up the entry path for Unity work with the Zoom Video SDK in the Zoom plugin for Claude. After `unity.md` come two concept files, on lifecycle workflow and on architecture. A session-join pattern example and high-level scenarios follow, then three references: a Unity reference map, environment variables, and versioning and compatibility. Troubleshooting of common issues is last. This sequence is the "Start Here" list of the `zoom-video-sdk-unity` skill.